Changing profiles doesn't drop admin access in the shell used for Claude Platform Admin API work. Once `ANTHROPIC_API_KEY` is unset and `ANTHROPIC_AUTH_TOKEN` is exported there, every SDK and `ant` CLI call carries that token regardless of the active profile. Other shells are affected through a separate path: any client in them that uses the active profile can act as an admin until the previous profile is restored. The cause is `ant auth login --profile admin --admin`, which makes `admin` the CLI's active profile.